Questions such as "what should I post this month?" or "what's my content plan?" call for a ranked 30-day brief, and so do an owner's questions about what is selling or what to promote this month. The owner has to approve that brief first, and only then does it pass to `social-content-engine` for asset generation. These triggers and this approval step belong to the content-strategy skill in Anthropic's Small Business plugin, which instructs Claude to obtain the sign-off.